**Two components in one plugin: a server and a skill**

An MCP server and a skill are packaged together in the plugin that brings Pinata file uploading, sharing and management to Claude. The server is called the Pinata MCP server, while the skill goes by pinata. A user looking for this pair will find it in the Claude marketplace on claude.com, where the combined package is listed as the Pinata plugin, made by Pinata.